Turn 1 of a text-only chat on Claude Haiku 4.5 produces thinking and a text response. In turn 2, the input consists of the system prompt, the first user message, that text response and the new user message. The thinking is absent even if the developer sent it back untouched, because the Claude API removed it to leave more tokens for the conversation itself. This is the automatic stripping of previous thinking blocks, the default on Haiku models through Claude Haiku 4.5 and on Opus models before 4.5 and Sonnet models before 4.6.